An airline's baggage-help chatbot reaches Claude through Amazon Bedrock, and a new engineer, Lindiwe, starts looking for a key in the Claude Console to wire it up. That is the wrong place to look.

Code that reaches Claude through a cloud platform authenticates with that platform's credentials. This holds for Claude Platform on AWS, Claude Models on Google Cloud, Claude in Microsoft Foundry and Amazon Bedrock.

Bedrock has two variants, and Lindiwe picks by what the chatbot calls. Claude in Amazon Bedrock (`bedrock-mantle`) is for the Messages API at `/anthropic/v1/messages`. Claude on Amazon Bedrock (`bedrock-runtime`) is for the `InvokeModel` and `Converse` APIs and for SDK clients such as `AnthropicBedrock`. Her chatbot calls `Converse`, so `bedrock-runtime` is the variant that applies.